**`/plugin errors` in Claude Code**

`/plugin errors` opens the Errors tab directly. Claude Code 2.1.361 added the command on January 6, 2027. It came with advice for one specific failure: when git can't sign in to install a plugin marketplace, the advice is to sign in and restart.

```
/plugin errors
```